A cosmetics brand's developer is building a monthly dashboard of rejected uploads, with a column for file name and another for sensitivity label. She plans to fill both columns afterward from whatever Anthropic's upload check recorded.

Those columns would stay empty. File checks, a beta part of Inference hooks for Claude Enterprise organizations that covers only some uploads on claude.ai, send a file frame (the file's metadata and sensitivity labels) to the company's AI security server for an allow or deny verdict. After the verdict, the check keeps no copy of the file or of its file frame. The check's own records hold no file name, label or content. An upload that the check refuses is not stored, so she cannot retrieve the rejected file later.

Her AI security server receives the file frame while deciding, which makes it the point where her dashboard could note those details.